A beta Claude API request written in C# that also uses a tool feature needs one more line in its `MessageCreateParams`. That line builds an instance of the specific beta tool class and places it in an array assigned to `Tools`. For calls to `client.Beta.Messages.Create` in the Anthropic C# SDK, the array's type is `BetaToolUnion[]`. The names `BetaSomeTool` and `<beta-flag>` here are placeholders for the feature's own tool class and flag.

```csharp
var response = await client.Beta.Messages.Create(new MessageCreateParams
{
    Model = "claude-opus-5-6",
    MaxTokens = 4096,
    Betas = ["<beta-flag>"],
    Messages = [ new BetaUserMessageParam { Content = "..." } ],
    Tools = new BetaToolUnion[] { new BetaSomeTool { ... } },
});
```